**In what forms can a document in a deployment's initial user message be supplied, according to the Anthropic Terraform provider's schema?**

There are four. In the `anthropic_beta_deployment` data source, `initial_events.user_message.content.document.source` is the source of the document data, and it has the read-only attributes `base64`, `file`, `text` and `url`. The `file` source holds `file_id`, the ID of a previously uploaded file. The `text` source keeps the plain text content in a string named `data`. The `url` source has a string named `url`, which is the URL of the document to fetch. The `base64` source carries base64-encoded document data in `data`, along with a `media_type`. Both `text` and `base64` use the name `data`, but only the `base64` one is encoded.